**Q: I told my manager that a Claude Enterprise MCP tunnel is encrypted all the way to our server and that other companies can't use it. Was I right?**

The second claim holds: a tunnel serves only the organization that created it. The first depends on your routes. TLS encrypts each request from Anthropic to `mcp-proxy`, the proxy in your network, and the proxy decrypts it there. The last hop follows the route, which points to the Model Context Protocol (MCP) server's internal HTTP or HTTPS URL. With an `http://` route, traffic between the proxy and the MCP server is unencrypted. Check the scheme of each route's internal URL before describing the whole path as encrypted.